**The hold on Claude's `wait` call timed out with nothing finished. Should I mark that result `failed`, and what order do the blocks go in?**

Send a plain `tool_result` with no `status`. In Anthropic's Python loop for async tools on the Messages API, a `wait` call (Claude's pause for background work) gets one of three short texts:

```python
if late_results:
    wait_answer = "A result arrived."
elif running:
    wait_answer = f"No news. The wait ended after {held_seconds} seconds."
else:
    wait_answer = "No call is running."
result = {"type": "tool_result", "tool_use_id": call.id, "content": wait_answer}
```

Your case is the middle branch. `late_results` are final results of slow calls, each under its original `tool_use_id`, and `running` holds the unfinished calls. In the `user` message, put the results for the current response's own calls first, `wait` included, and the late final results after them.